A plumber in Austin has no page design and no written copy, only the facts of his trade: what he does, what it costs and when he works. He wants a website built from those facts alone.

The WeInc connector for Claude builds a site from a plain description. He could type: "Make a website for Rivera Plumbing in Austin, we do drain cleaning from $120, open Mon-Sat 7am-6pm". According to WeInc's marketplace listing, a finished draft is in his WeInc account in seconds, with his services, prices and hours on it.

The same approach covers a restaurant, salon, law firm, clinic, gym, church, school, charity, consultant or shop. It also covers online stores, blogs, portfolios, landing pages, and wedding or event pages with RSVPs.